**We package several Claude Code plugins together, with one depending on the others. What goes in the settings to roll the set out?**

Name the bundle plugin, meaning the one that carries the dependencies, in `enabledPlugins`. That key lists plugins in the form `plugin-name@marketplace-name`, so for a bundle called `team-bundle` the entry looks like this:

```json
{
  "enabledPlugins": {
    "team-bundle@your-marketplace": true
  }
}
```

Your own marketplace is registered separately under `extraKnownMarketplaces`. Where you put the keys matters too. In managed settings, Claude Code installs the named plugin no later than the user's next session. In a repository's `.claude/settings.json`, `enabledPlugins` doesn't install it, so contributors run `claude plugin install <name>@<marketplace> --scope project`, unless a local `directory` or `file` marketplace lists the plugin with a relative-path `source`.